An engineer at a robotics lab has a block of bytes in C# and must give its address to a native send function. Her concern is that .NET could relocate the bytes in memory while native code is reading them.

The Zoom plugin's UI Integration Guide for Zoom Video SDK Windows handles this in C++/CLI with `pin_ptr`, which pins a managed array so the garbage collector can't move it:

```cpp
void SendData(array<Byte>^ data) {
    if (data == nullptr || data->Length == 0) return;

    pin_ptr<Byte> pinned = &data[0];
    unsigned char* nativePtr = pinned;

    m_pNative->sendData(nativePtr, data->Length);
}
```

The function returns early if the array is null or empty. Otherwise it pins the array at its first element, converts the pinned pointer to `unsigned char*`, and passes it with `data->Length`. No unpin call is needed, since the `pin_ptr` unpins the array automatically when it goes out of scope.